To have a regulatory applicability brief written against what a company actually ships, with the action table saved next to the regulation text, the inputs need to sit together on the computer. A folder such as Regulatory / EU-AI-Act might hold eu-ai-act-final-text.pdf, product-descriptions.docx and current-privacy-and-ai-policies.pdf. Selecting it through Add folder in the Claude desktop app makes it the working folder for Claude Cowork, which Claude both reads from and writes its results to.